Raw HTTP commands fill the shell script that a radio station uses to turn its playlist into short Claude-written show notes. The request body is glued together from strings, and a chain of text filters digs the answer out of each response. A misplaced quote breaks it regularly.

Anthropic's `ant` CLI is the official command-line tool for this kind of job. It is built for shell scripting against the Claude API and addresses both weak spots. Typed flags take the place of the hand-assembled request, and response transforms take over the reshaping of what comes back.

To get it, the maintainer goes to the releases of `github.com/anthropics/anthropic-cli`, where the tool is published. The latest version is `2.24.0`. The script still sends each request and handles each response itself, because `ant` is a tool for calling the API directly.